An annotated class for the input and a lambda for the behavior are the two ingredients of a tool in the Claude Java SDK's beta tool runner. The class carries the descriptions:

```java
@JsonClassDescription("Search documents for relevant information")
static class SearchDocuments {
    @JsonPropertyDescription("Search query")
    public String query;
}
```

`BetaRunnableTool.of(SearchDocuments.class, input -> ...)` joins the class to the function that runs when Claude calls the tool. Stored as `searchDocuments`, the tool is registered with `.addTool(searchDocuments)` while building `MessageCreateParams`. Passing those params to `client.beta().messages().toolRunner(...)` produces a `BetaToolRunner`, which can be looped over to read each `BetaMessage`.